**Our old collector URL redirects to the new one, so I left the Claude API OpenTelemetry destination unchanged. HTTP clients follow redirects anyway, right? Now it reports "Redirect (status 3xx)".**

The Claude API doesn't follow redirects when it delivers spans. Edit the destination, meaning the saved OTLP endpoint settings, so that it uses the URL that your endpoint redirects to.

A `3xx` redirect also makes the API disable the destination, and spans dropped while it's disabled aren't sent afterward. Open it on the Claude Console's OpenTelemetry settings page with the **Workspace** filter on **All**, update the URL, and save. If the **OTLP endpoint URL** has a new host, enter the header values again. Check the fix with **Send test**, then click **Enable**.